The revenue operations analyst at a software reseller has a HubSpot token ready for Claude and has started drafting a long cheat sheet of API calls. His plan is to paste it into each conversation so Claude can work out how to fetch deals.

Anthropic's plugin marketplace already has a HubSpot plugin for this purpose. The HubSpot connector for Claude Tag should be paired with that plugin: the connector holds Claude's credential and calls HubSpot's HTTP API, and the plugin is there so Claude knows how to call that API.

There are two ways to add it. When an admin adds HubSpot from **Organization settings > Claude Tag > Claude's connectors**, the connect form may offer to include the HubSpot plugin, and that box should stay selected. If the form makes no such offer, the admin adds the plugin on the **Skills and plugins** tab.